**Five classification calls compared**

Step 4 of the worker-classification skill, part of the employment-legal plugin in Anthropic's claude-for-legal repository, assigns a proposed engagement one of five classifications. The table sets each beside the next step that the skill's output prescribes once the call is confirmed.

| Call | When it applies | What follows |
|---|---|---|
| Employee (W-2) | Facts support employment under one or more applicable tests for the relevant purposes | Run `/employment-legal:hiring-review` on the offer letter, restrictive covenants and jurisdiction-specific requirements |
| Independent Contractor (1099) | Facts support contractor (IC) status under all applicable tests for those purposes | No offer letter review; the written agreement should reflect IC-supporting terms before the engagement starts |
| Temp via staffing agency | Worker is on the agency's payroll and the company is a client | Coordinate with the agency on the worker agreement; no hiring review |
| Vendor/SOW | Company-to-company engagement, with the worker employed by the vendor entity | Coordinate with the vendor on the worker agreement; no hiring review |
| Unclear / close call | Facts cut both ways under one or more tests | The analysis states which test is the problem and why |

The first two rows are uneven. A single applicable test pointing to employment is enough for the employee call, whereas the contractor call needs every applicable test to agree.

The two intermediary structures differ in risk. With an agency temp, the skill warns of co-employment risk if the company exercises day-to-day control, and it directs research into the applicable joint-employer standard where relevant. It describes the Vendor/SOW arrangement as the cleanest structure, on the condition that the facts support it.